The `Authorization` header carries the credential in the example request for List Slack Workspaces (`GET /v1/organizations/claude_tag/slack_workspaces`), a method of the Claude API's beta Claude Tag API. Its value is the word `Bearer` followed by the API key, which the example reads from the `ANTHROPIC_API_KEY` environment variable.

```bash
curl https://api.anthropic.com/v1/organizations/claude_tag/slack_workspaces \
    -H 'anthropic-version: 2026-10-21' \
    -H 'anthropic-beta: experimental-claude-tag-2026-10-21' \
    -H "Authorization: Bearer $ANTHROPIC_API_KEY"
```